Deciding Whether to Try Code Mode: Questions and Answers

**Which Claude Code users did the November 23, 2026 announcement cover?**
The claude.com changelog entry of that date said Code Mode, an experimental feature, was now available in Claude Code terminal sessions on four platforms: Claude Platform on AWS, Microsoft Foundry, Google Cloud's Agent Platform, and Amazon Bedrock.

**What does Code Mode do?**
When it is on, Claude takes tool calls that are related to each other and combines them into one piece of JavaScript.

**What kind of job is it meant for?**
It fits work that involves many tool calls. The changelog's example is an edit repeated across files. Suppose a developer on Amazon Bedrock needs the same change made in a long list of files; that task involves many related calls, which is the situation Code Mode suits.

**What has to happen before using it?**
The developer needs Claude Code at version 2.1.331 or later, so an older installation must be updated first. They then check the requirements and launch Claude Code with Code Mode turned on.

**What is the launch command?**
Setting an environment variable in the command that starts Claude Code turns the feature on:

```
CLAUDE_CODE_EXPERIMENTAL_CODE_MODE=1 claude
```